Two envelopes land on the desk of a senior counsel at an airline on the same afternoon. One holds a vendor's letter insisting on compensation, and the other holds a court order to produce records. He needs a first read of each. The `litigation-legal` plugin in Anthropic's anthropics/claude-for-legal repository triages both kinds of inbound document, each with a command that takes a `[path]` argument:

```
/litigation-legal:demand-received [path]
/litigation-legal:subpoena-triage [path]
```

For the inbound demand letter, the first command provides an options analysis and a portfolio cross-check, then hands off to matter intake or demand intake. For the subpoena, the second command classifies it, covers scope, burden and privilege, and produces an objections framework and a compliance plan. Each result is a draft that he reviews and verifies before deciding how to respond.